**Q: Our target is privately held. Is the Corp Dev tear sheet from the S&P Global plugin still worth running, or is it really meant for public companies?**

It is meant to cover private targets too. The Corporate Development (Corp Dev) template of the tear-sheet skill, in the anthropics/financial-services repository, says that for a private target the profile leans heavily on qualitative sections: Business Overview, Strategic Fit and Relationships. It describes this as "expected and still highly valuable." On valuation, the template skips trading multiples for private companies but notes that precedent transactions, data permitting, are still useful.